**Progress updates between tool calls (Claude API)**

Progress updates are notes that some Claude models write between tool calls. On the models that write them, the Claude API returns these notes as thinking blocks, and those blocks are empty by default. An agent built on such a model therefore seems to fall silent from one tool call to the next. Showing progress updates is the fix, and it makes the notes visible.